A developer reading transcripts from a costly Claude agent may notice two distinct symptoms. In some runs the same information is fetched a second time and the reasoning circles back over settled ground. In others, tools are called although the task could have finished without them. Benchmark evals tied each symptom to a prompt instruction that requests more diligence. Repeated lookups and renewed deliberation were traced to "verify twice", and the surplus tool calls were traced to "be maximally thorough".